**Compiler says "unresolved import" for my session event enums. I tried `types::beta::sessions`. Rust SDK, Claude Managed Agents.**

Go one module deeper. The Rust SDK keeps the session event types for Managed Agents (beta) in `anthropic::types::beta::sessions::events`. `BetaManagedAgentsStreamSessionEvents` covers what you read from the stream, and `BetaManagedAgentsEventParams` covers what you send, wrapped in `EventSendParams`. The other three describe the blocks of an agent message, the permission on a tool call and your allow-or-deny answer. Short aliases keep a `match` readable:

```rust
use anthropic::types::beta::sessions::events::{
    BetaManagedAgentsAgentEvaluatedPermission as Permission,
    BetaManagedAgentsAgentMessageContentBlock as Block,
    BetaManagedAgentsEventParams as UserEvent,
    BetaManagedAgentsStreamSessionEvents as Event,
    BetaManagedAgentsUserToolConfirmationResult as Decision,
    EventSendParams,
};
```

For any name not listed here, check the crate's source instead of guessing.